Farah, a contract developer, has a bug fix ready for the Anthropic SDK for Python. Before submitting it, she wants to know under what terms other people will be able to use the code she contributes.

CONTRIBUTING.md in anthropics/anthropic-sdk-python states the terms: by contributing to the repository, contributors agree that their contributions are licensed under the Apache License, Version 2.0. The details are in the repository's `LICENSE` file. The agreement comes with the act of contributing, so Farah's patch falls under that license.

She also notices a `LICENSE-MIT` file. The README explains it: versions released before the change from the MIT License, and third-party contributions merged before it, remain under the MIT License. Her new contribution falls under the Apache License, Version 2.0.